Claude can do the first read of a legal document for a legal team, such as a non-disclosure agreement (NDA), a vendor agreement, or a policy draft. It works from the team's own playbook (the standard positions and fallback clauses the team uses), quotes the text behind each finding, and says when it finds nothing on a point. The decision still belongs to a lawyer. Where the playbook does not address an issue, the lawyer sets the position.